An application that supports several Claude generations through the Claude API has to pick its text editor tool definition per model. Requests aimed at anything before Claude 4 take the version dated January 24, 2025, while Claude 4 and later models take the one dated July 28, 2025. The corresponding `type` strings for this client tool are `text_editor_20250124` and `text_editor_20250728`.